**Model versus platform: which variable limits OpenTelemetry tracing for Claude**

Two choices shape any Claude deployment: the model that answers requests and the platform that serves them. For OpenTelemetry (OTel), the vendor-neutral tracing standard that records each request as a trace made of steps called spans, only the second choice narrows what can be traced.

The model choice imposes no limit. OpenTelemetry is available on every model, so moving a workload from `claude-haiku-4-5-20251001` to `claude-opus-5-6` raises no question about tracing support.

The platform choice determines which APIs are listed as traceable, and the seven platforms fall into two groups:

| Group | Platforms | APIs with OpenTelemetry listed |
| --- | --- | --- |
| First | Claude API, Claude Platform on AWS, Claude Models on Google Cloud (Anthropic managed) | Messages API and Managed Agents |
| Second | Amazon Bedrock, Amazon Bedrock (bedrock-runtime), Claude Models on Google Cloud (Google managed), Microsoft Foundry | Messages API only |

The Messages API is the common denominator. It is the single API marked "Available" on all seven platforms, and each of those entries covers all models. An application built solely on Messages API requests therefore has listed tracing support on whichever of the seven it runs.

Managed Agents, whose sessions produce a span for each Sessions API request and a turn span for each agent turn, appears only in the first group. Inside that group the model again makes no difference: on the Claude API, Claude Platform on AWS, and Claude Models on Google Cloud (Anthropic managed), Managed Agents tracing is available for all models.